**I've been placing commercial lines for twenty years. With MGT Quoting, once Claude validates and rates the quote, can I have it bind the policy and collect the premium so the client is covered that day?**

No. The MGT Quoting plugin is limited to quoting MGT small-business commercial insurance, and Claude doesn't bind coverage or take payment through it. A validated and rated quote also isn't final: the plugin's listing states that "Every quote stays subject to MGT underwriting review." That applies to every quote the plugin produces, so a quote coming out of your conversation with Claude should not be presented to a client as coverage in force.